`/v1/organizations/telemetry_destinations` is the Admin API path for OpenTelemetry destinations. These requests on it are sensitive actions in a Claude Console organization, meant for an access token with the `org:admin` scope:

```
POST   /v1/organizations/telemetry_destinations
POST   /v1/organizations/telemetry_destinations/{destination_id}
DELETE /v1/organizations/telemetry_destinations/{destination_id}
POST   /v1/organizations/telemetry_destinations/{destination_id}/workspaces/{workspace_id}
DELETE /v1/organizations/telemetry_destinations/{destination_id}/workspaces/{workspace_id}
POST   /v1/organizations/telemetry_destinations/{destination_id}/test
```

In order, they add, change and delete a destination, add and remove a workspace on it, and test it. A Console Admin API key cannot add, change or delete a destination or change its workspaces, even with the exception for API keys on.